# Questions and answers on Anthropic's Curative article

**What is the article?**
"How Curative is building a national provider network with agents on Claude" was published on November 10, 2026. Its authors are Camy Pearson and Michael Segner, and it belongs to Anthropic's series "How startups build with Claude."

**What is its main claim?**
Curative, a health insurer, built a hierarchy of agents on Claude that let it sign provider contracts about 50 times faster than its team managed in 2025.

**Which tools does Curative use?**
The stack listed is the Claude Platform, Claude Code and a bespoke claims system.

**How large is the company?**
The article reports a $150M Series B at a $1.275B valuation. As of December 2025, Curative had 165,000+ members and 1,200+ employers.

**Do the agents do anything besides provider contracting?**
Yes. Gwen is the agent for provider deals, and a second agent named Brad, based on Claude Opus, helps sell Curative's plan to employers, mainly by way of brokers. Brad follows up with the broker on each quote. It also extracts employee data from spreadsheets that underwriters previously scrubbed by hand, which helps them move faster.

**What changed for claims disputes?**
Human-agent teams answer disputes that arrive by email or fax. "Claims dispute responses used to take about 90 days and now take under 30 minutes by email or fax," said CEO Fred Turner. In his account, most payers rely on mail-merged templates that usually don't explain what is going on, whereas Curative's providers "get a customized letter that explains the specifics of the individual claim, what's happening, and why."